The comparison table of the trade-study-report skill in Claude for Manufacturing puts options in rows and criteria in columns. Each cell shows the raw score and the normalized score, and for the winning combination of weights it also shows the contribution to the total. The table gives the weighted total for each option and ranks those totals. The origin of every score is cited as laid down in the skill's `matrix-and-scoring.md` reference.